How much context does a Claude model get on Microsoft Foundry? The answer is either 200k tokens or 1M tokens, depending on the model. Only two models sit at 200k: Claude Opus 4.5 (deprecated) and Claude Haiku 4.5. A team on Claude Haiku 4.5 whose prompts outgrow that size could deploy Claude Haiku 5.5, since all the remaining available models on Foundry have a 1M-token context window.